**Q: First long-running agent for me. I inherited a rule that makes it report status after every three tool calls. Is that still how it's done on Claude Opus 5.6?**

That scheduled approach should go. Claude Opus 5.6 writes its own progress updates during long agentic tasks, meaning tasks in which the model works through many steps with tools. This is a change for code that migrates from Claude Opus 4.6, 4.5 or 4.1.

Rather than forcing a status message on a fixed schedule, prompt for progress updates. In practice, remove the every-three-calls rule and use the prompt to tell Claude Opus 5.6 about the updates that you want during the task.